A brand writer has spent weeks on the tone of a launch page and worries that a legal review will replace his lines with flat, cautious text. His manager, meanwhile, hopes the review might draft the unwritten half of the page.

Neither matches what the marketing-claims-review skill is for. The skill, in the product-legal plugin of Anthropic's claude-for-legal repository, does not write the marketing. It fixes what is wrong with existing copy. Its suggested rewrites keep the energy, but the marketer owns the voice.

The skill's own examples show the scale of the edits. "Finally, a secure alternative", which implies that competitors are insecure, becomes "Finally, security you can verify". "Always" becomes "Typically". For a short asset such as a tagline, the output is the revised line itself. The writer still has to draft the missing half of the page.